**Q: My OAuth client is pre-registered. What can I configure per server in the MCP Inspector, and where do I get the redirect URI?**

Open the server's Server Settings in the web client and go to **OAuth Settings**. The **Redirect URI** field is read-only and meant for copying into your pre-registered client. It follows the origin you opened the Inspector at and the callback path, so it changes if either of those does.

The same group includes:

- client ID and secret
- **Scopes**, separated by spaces
- **Request refresh token**
- **Send scope on token refresh**
- **Use DPoP (sender-constrained tokens)**
- **Revoke tokens on clear**
- additional authorization parameters
- overrides for the authorization URL and the token URL